Ingrid tries to match setting changes in Claude against her inventory of internal tool servers by comparing full addresses. Nothing matches, because her inventory includes paths and the records she pulled do not.

Those records are `mcp_server_managed_auth_updated` activities from the Compliance API (`GET /v1/compliance/activities`), which track an MCP server's enterprise managed authorization (auto-connect) settings. Their `mcp_server_url` field holds only the origin at the time of the change: scheme, host and port, with the default port omitted. The path is never included. A server at `https://tools.example.com:443/mcp` would appear as:

```json
{ "mcp_server_url": "https://tools.example.com" }
```

The field is null when the origin is not available, and also on activities recorded before it was limited to the origin. Ingrid can reduce her inventory to origins, or identify servers by `mcp_server_id` instead.